**Why `/café` must be sent as `/caf%C3%A9` through srt**

Inside a tunnel that the Anthropic Sandbox Runtime (srt) TLS-terminates, a raw non-ASCII byte in the target makes the runtime's HTTP parser refuse the request, so `/café` has to be sent as `/caf%C3%A9`. Spaces and malformed headers fail likewise: 400, a logged violation and the end of the tunnel, whether or not `filterRequest` is set. The 400 and the violation also apply to non-UTF-8 targets and to targets that are neither origin form, an absolute `http(s)` URI, nor `*` for `OPTIONS`. No `ambiguousRequestTarget` mode changes this.